Auto is a Claude permission mode, and it is one of the settings in which Claude can make changes through the Google Drive connector without asking first. In such settings, Claude can create files in the user's Drive, and it can share, move, or trash the files that it created, with no prompt to the user. Anyone who wants to approve each change personally should check the approval settings before starting to work with the connector.